**My workspace has a few legacy systems in it. How does the Code Modernization pane decide which one to show, and can I lock it to one kind of modernization?**

Two options of the Code Modernization plugin's early-access live progress pane handle this, both set in `/config` or under `pluginConfigs` in settings. The `system` option names the system to follow, using letters, digits, `-` and `_`. Left unset, it defaults to the first system under `analysis/`, and otherwise to the first under `legacy/`.

The `track` option concerns the way a system is being modernized. Its default, `auto`, follows whichever way the plugin's commands are working on that system. Setting it to `transform`, `uplift` or `reimagine` pins the pane to that one track.